# Design note: the MCP request path in Claude for Desktop, and where to look when a tool call fails

In the Model Context Protocol (MCP), a tool is a function that a server exposes and a language model can call with user approval. This note follows one request through Claude for Desktop and ties it to the checks for tool calls that fail silently.

**The outbound half.** A user's question goes from the client to Claude. Claude analyzes the tools on offer and decides which to use, and it may pick more than one. Execution then passes to the client, which runs the selected tools through the MCP server. Claude makes the decision, and the client carries it out.

**The return half.** Tool results are sent back to Claude, which formulates a natural language response, and that response is what the user sees on screen.

**The silent failure.** Sometimes Claude attempts to use a server's tools and the calls fail. Three checks apply:

1. Look through Claude's logs for errors.
2. Verify that the server builds and runs without errors. For the Kotlin version of the weather server in the MCP "Build an MCP server" tutorial, that means commands such as these:

```bash
./gradlew build
java -jar build/libs/weather-all.jar
```

3. Try restarting Claude for Desktop.

**What the server's log shows.** For the first check, Claude for Desktop keeps whatever a server writes to stderr (standard error) in a file named `mcp-server-SERVERNAME.log`. Servers that communicate over stdio may route all of their logging to stderr, so the file is not limited to errors and can include routine messages as well.